**Briefing: Dx Devextreme, a DevExpress plugin for Claude**

*What it is.* Dx Devextreme is a plugin in the Claude marketplace. DevExpress made it, and the marketplace files it under two categories, Engineering and Code. Its subject is DevExtreme, whose components include the DataGrid, the Scheduler and the Form.

*Developer tier.* The plugin carries the Verified tier. Verified plugins come from developers whose identity Anthropic has verified, so the label is a statement about the developer, in this case DevExpress.

*Skill subjects.* The plugin supplies DevExtreme skills in fourteen areas: App Setup, DataGrid, Scheduler, Form, Chat, Button, SelectBox, DateBox, CheckBox, NumberBox, TextBox, TextArea, DataSource and Theming. App Setup deals with getting DevExtreme into a project, and DataSource deals with the data layer.

*Targets.* The skills are written for five targets, which are Angular, React, Vue, jQuery and ASP.NET Core Controls. A team that maintains a jQuery application and a team that builds in Vue are both within the plugin's stated coverage.

*External connection.* Besides its skills, the plugin includes an item named Dxdocs. Dxdocs connects to api.devexpress.com.

*In one sentence.* Dx Devextreme is DevExpress's Verified plugin for Claude, combining Dxdocs with DevExtreme skills for fourteen subjects across Angular, React, Vue, jQuery and ASP.NET Core Controls.